A home-brewing app's recipe assistant runs on `claude-opus-5-6` and was configured to think hard about each batch. The developer is about to try a different model in fast mode and wonders whether that setting comes along.

In Claude Managed Agents the setting is `effort`, stored in the agent's `model` object, here as `"high"`. When `POST /v1/agents/{id}` supplies a `model` object without `effort`, the outcome depends on the model `id`. With the same `id`, the stored level survives:

```json
{"model": {"id": "claude-opus-5-6", "inference_geo": "global"}}
```

With a different `id`, effort resets to the new model's default:

```json
{"model": {"id": "claude-opus-5-5", "speed": "fast"}}
```

To control the level when switching models, include `effort` in the object. It is the only `model` field with this exception; the others, such as `inference_geo`, are replaced along with the object.